**Q: Who does what in the "split reading from acting" setup? And is it one session or several?**

In Claude Managed Agents (beta), it is a single multiagent session that contains three agents. The lead agent, which the session runs, hands out tasks and holds no built-in tools. The fetcher reads the web with `web_fetch` and `web_search` only, each limited by `allowed_domains`. The writer changes files or records and has no web tools.

Keep the writer's tools on the `auto` or `always_ask` permission policy, because the lead can pass text from untrusted pages on to the writer. The three agents also share the sandbox, its files and the vault credentials, so only their tools and conversations are separated. A stronger split uses two sessions with separate environments and vaults.